A developer who wants to know how the Zoom Meeting SDK's Electron wrapper is structured can summarize it with three terms: services, controllers and event callbacks. Services and controllers are what an app gets hold of before acting, and callbacks are where results and error codes arrive. This service + controller + event callback model is the description given in the Meeting SDK Electron architecture guide of the partner-built Zoom plugin, found in the knowledge-work-plugins repository that Anthropic publishes on GitHub.